`detection_timeout` is a status message from the Claude API code execution tool. It appears in the output of a Python cell that ran past the 90-second wall-clock limit in programmatic tool calling, the feature where sandbox code calls the request's other tools. The cell comes back as a normal code execution result whose `return_code` is non-zero. `execution_time_exceeded` is a separate signal: it is the error code that the API returns when a whole tool call exceeds the maximum execution time.